**`client.beta.messages.create` for a `"self"` billing policy**

`client.beta.messages.create` is the Anthropic Python SDK method that takes a `betas` list and a `billing_policy`. For Linked billing (beta, Claude API), passing `"bill_to": "self"` charges your organization rather than the customer named by `user_profile_id`, and the request must list `user-profiles-billing-2026-10-01` in `betas`. Organizations that Anthropic has limited to billing customers get `linked_billing_required` for this call.

```python
import anthropic

client = anthropic.Anthropic()

message = client.beta.messages.create(
    model="claude-opus-5-6",
    max_tokens=1024,
    messages=[{"role": "user", "content": "Hello, Claude"}],
    betas=["user-profiles-billing-2026-10-01"],
    user_profile_id="uprof_01HV9Z",
    billing_policy={"type": "billing_policy", "bill_to": "self"},
)
```